**I thought server tools kept running until Claude was done. Is there actually a cap per request?**

Yes. Server tools such as web search run in a server-side sampling loop with a default limit of 10 iterations. When the loop reaches that limit, the Claude Messages API can return `stop_reason` `pause_turn`, and the turn is unfinished.

To let Claude carry on, add the paused content unchanged as an assistant message and send the request again, with the same `tools` and no user message after it:

```python
if response.stop_reason == "pause_turn":
    messages.append({"role": "assistant", "content": response.content})
    response = client.messages.create(
        model="claude-opus-5-6",
        max_tokens=4096,
        messages=messages,
        tools=tools,
    )
```

Send the container ID too if the response includes a `container`. Requests that enable Resumable Messages (beta) continue with a resumption token instead.